**The customer's role in Cloud Storage setup for EFS**

The Cloud Storage setup steps for Enterprise Frontier Safeguards (EFS) on Claude Platform are shared between you and a customer who holds their own Google Cloud Storage bucket. The customer performs only the Google Cloud steps, using the Terraform file and commands that you give them. The remaining steps belong to your organization. When something fails, the customer brings the failure to you. Tell the customer this when you hand over the materials.